`/math-proof:siege` is a multi-agent Claude Code skill in the math-proof plugin, published in Anthropic's claude-plugins-official repository. Its plan brief, the instructions given to the judge sub-agent that directs each round, tells the judge not to swap the goal for a weaker one because the goal is proving hard. The goal is the headline claim that the run is trying to settle. The single exception is coming back to a goal already proved. Whatever was established toward an unreached goal is presented as it stands by the proof-writing steps.